Tomás has just joined a logistics team and finds a JavaScript file in the repository's `.claude/workflows/` folder. It calls functions he doesn't recognize, and he wants to understand it before running anything.

He is looking at a saved Claude Code dynamic workflow, a script that orchestrates subagents (worker agents) and runs as a slash command. The file has two parts. A `meta` block comes first. After it is the body, ordinary JavaScript in which `await` is allowed at the top level.

Three functions do the orchestrating:

- `agent()` starts a single subagent.
- `pipeline()` takes a list and runs one subagent for each item.
- `parallel()` launches a set of agent tasks simultaneously and waits until all have finished.

With those in mind, Tomás can read the file from top to bottom. A `pipeline()` over file names means one worker per file, and a `parallel()` call means the script waits there for the whole group.